Settings for calling Claude on Microsoft Foundry can be kept out of Ruby code by placing them in two environment variables:

```bash
export ANTHROPIC_FOUNDRY_RESOURCE="your-resource"
export ANTHROPIC_FOUNDRY_API_KEY="your-api-key"
```

Supplying them in code works as well, through `resource:` and `api_key:`, and an application using Microsoft Entra ID swaps `api_key:` for `azure_ad_token_provider:`. The class that takes this configuration is `Anthropic::FoundryClient`, which the Anthropic Ruby SDK includes in the main `anthropic` gem.